**Checking a Claude Desktop deep link from the command line**

Before placing a `claude://` link in a website, script, or app, you can check it by asking the operating system to open it from a command line. With the test URL below, success means that Claude Desktop shows a new chat whose prompt field contains "Hello". The command depends on the platform.

Linux terminals use `xdg-open`:

```
xdg-open "claude://claude.ai/new?q=Hello"
```

Command Prompt on Windows uses `start`, followed by an empty pair of quotes:

```
start "" "claude://claude.ai/new?q=Hello"
```

Terminal on macOS uses `open`:

```
open "claude://claude.ai/new?q=Hello"
```